Data analyst Noor runs long queries through Claude in the Desktop app's Code tab. She wants a soft hush while she works and a little rising chime when an answer is ready, and she needs to know how to lay out both in her Claude Code mod.

A mod is a plugin, and it passes a `sound` object to `$.theme.set`. That object has two parts: `ambience` for background sound and `cues` for event sounds. Each sound is a list of `layers`.

```javascript
const sound = {
  ambience: {
    layers: [{ wave: 'brown', drone: true, gain: 0.2 }],
  },
  cues: {
    done: {
      layers: [{ wave: 'bell', notes: ['C5', 'E5', 'G5'], step: 0.15, gain: 0.3 }],
    },
  },
}
```

This plays soft noise in the background and three bell notes when Claude finishes a turn. It needs Claude Code v2.1.329 or later in the Code tab, and stays silent until Noor turns sound on with the speaker button in the session's title bar.